**Questions and answers on the legal plugin's `/brief` skill**

*What is the skill?*
It is part of the legal plugin in Anthropic's knowledge-work-plugins repository, which is designed primarily for Cowork, Anthropic's agentic desktop application, and also works in Claude Code. The skill generates daily, topic and incident briefs for legal work.

*How is an incident brief organized?*
Its template has nine sections. Situation Summary comes first, then Timeline, Immediate Legal Considerations, Relevant Agreements and Internal Response. Key Contacts, Recommended Immediate Actions and Information Gaps follow, and Sources Checked is last.

*How are preservation duties handled?*
The skill directs Claude to flag any litigation hold or preservation obligations immediately. Both terms refer to duties to retain material.

*Is every incident brief marked as privileged?*
The instruction is conditional. Claude is told to note privilege considerations and to mark the brief as attorney-client privileged / work product if that is appropriate.

*Does any mode adapt to the person using it?*
The skill gives that instruction for daily briefs, which are morning summaries of legal-relevant items requested with `/brief daily`. Claude is to learn the user's preferences over time, meaning both what the user finds useful and what the user wants filtered out.

*Can a brief be treated as legal advice?*
No. The skill says that it assists with legal workflows but does not provide legal advice, and that qualified legal professionals should review briefings before they are relied upon.